Refactoring with a clear scope works well in a Claude Code cloud session, a session on cloud infrastructure that works with your GitHub repository. It covers extracting code, splitting up large files, and organizing module structure. Defined boundaries make mid-task guidance unlikely, and test suites let Claude verify that existing functionality didn't break. This example prompt divides one large class:

```
The UserService class in /src/services/user.go is 800 lines long.
Split it into three focused services:
  - UserAuthService (login/logout/sessions)
  - UserProfileService (profile CRUD operations)
  - UserPreferencesService (settings/preferences)

Ensure all tests still pass.
```